**Briefing: Claude Tag reaches Slack group DMs (October 2, 2026)**

**What changed.** Anthropic's Claude changelog announced on October 2, 2026 that Claude Tag now works in Slack group DMs. Claude Tag lets people in Slack mention @Claude with a request, and a group DM is a direct message conversation among several people. With this change, a few people can share a task with Claude without creating a channel for it. The changelog entry illustrated this with a group DM among Mila, Theo and Claude, in which Theo asks @Claude for an offsite agenda and Claude replies with a draft.

**Who has it.** The entry was labeled Beta, listed Slack as its surface, and named two account types, Team and Enterprise. As of that date, Claude Tag was in beta on Claude's Team and Enterprise plans. Anthropic said that its docs cover access and settings.

**Who pays.** Work that Claude Tag does in a group DM bills to the user's organization, not to the user's individual seat on the plan. In the changelog's words to users, "The work bills to your organization, not your seat." In the offsite example, the draft agenda that Theo requested would be charged to his organization and not to Theo's seat.